Even once you have deleted a widget that Claude made for your iPhone or iPad, the requests it sent to Claude earlier are kept, and that includes safety checks on its actions. For custom widgets in the Claude app, a beta feature on Pro, Max, and Ultra plans, these past requests are retained according to Anthropic's data retention practices.